A meetup organizer plans a live demo and worries that an agent asked for a report will keep polishing it while the audience waits. The `postmortem-report` skill in Anthropic's "Ship Your First Managed Agent" workshop sample, which governs how the agent builds a postmortem PDF, contains instructions aimed at speed. It tells the agent to be quick: write one script, run it, and fix it only if it errors. The report should be two to four pages, and the agent is told not to render the PDF to images to inspect it.

A layout rule accompanies these limits. Everything must stay inside the page margins, which the skill says to achieve by wrapping the title and any long table cell instead of letting them run off the edge.